A support-desk team redeploys its agent host often, and the deploy script simply kills the Python process. They worry about notes the agent had just edited in its memory files when the kill arrived.

For a Claude Managed Agents self-hosted sandbox, the right shutdown is to cancel the task running `EnvironmentWorker.run()`. On cancellation the worker stops its in-flight work item and uploads changed memory files before exiting. Wire SIGINT and SIGTERM to `task.cancel`, then await the task while suppressing the cancellation error. Inside the async function that built `worker`:

```python
import asyncio
import contextlib
import signal

task = asyncio.create_task(worker.run())
loop = asyncio.get_running_loop()
for signum in (signal.SIGINT, signal.SIGTERM):
    loop.add_signal_handler(signum, task.cancel)
with contextlib.suppress(asyncio.CancelledError):
    await task
```

The deploy script then sends SIGTERM and lets the process exit by itself.